Source control for Agent Skills means keeping each Skill directory in Git. The fit is direct: a Skill is a directory holding `SKILL.md` plus any bundled files, and that directory maps naturally to a folder tracked by Git. An enterprise gains three things from this arrangement. History tracking shows how the Skill's files have changed, pull requests provide a place for code review, and the stored history gives the team the capability to roll back.